Data that Anthropic writes for automated safety monitoring does not sit in a customer's bucket without a time limit. With the beta Enterprise Frontier Safeguards (EFS), this Sealed Safety Data, which the customer's team can't read even in storage it owns, remains for a limited number of days once the request has gone out. The figure is up to 28 days, and EFS calls that span the retention period.